An inventory reconciliation agent on the Claude API is capped at a set number of calls per task. Its developer wants to warn the model one turn ahead that it must answer next, and she is unsure where the warning goes when that turn contains several tool results.

This warning is a last-call message, and it is placed the same way as an elapsed-time clock shown to the model. One option is to send it as a new message; for the clock, the preferred kind is a mid-conversation system message where the model accepts one. The other is the in-message form, where the notice goes at the end of each of that turn's tool results.

She should read the target model's migration guidance first, because some models treat harness text inside or straight after a tool result as a possible prompt injection.